The `model` setting of a Claude Tag Slack channel states which model Claude uses there. Its value is either a model identifier or the name of a model line. The nearest settings level that sets it, among the channel and the levels above, decides. When no level sets it, Claude uses the product's default model. The Anthropic Terraform provider returns it as a read-only String in `items.settings` of `anthropic_beta_claude_tag_slack_channels`.

```hcl
data "anthropic_beta_claude_tag_slack_channels" "example" {
  slack_workspace_id = "T0123ABCD"
  include_inherited  = true
}

output "models" {
  value = data.anthropic_beta_claude_tag_slack_channels.example.items[*].settings.model
}
```